**Comparison: which uploads a connector replaces in Claude for Manufacturing**

The document request in Step 2 of the Claude for Manufacturing `onboarding` skill differs from plant to plant. It runs after Step 1 on purpose, so the live connectors are already known and no one is asked for a document that a connector covers. Covered lines are marked `(skip — <system> is connected)`, worked out per line from Step 1's results and never taken from a fixed list.

| Connected system | Effect on the request | Reason |
|---|---|---|
| NetSuite (ERP) | Part master / routing export is skipped | The connector covers it |
| Infor M3 (ERP) | Part master is skipped, routing export is still asked for | M3 gives the plugin no routings |
| A CMMS (maintenance system), status `live (custom)` | Maintenance history is skipped | The connector covers it |
| Microsoft 365 | Nothing is skipped | The connector reads documents but does not know which one is the template |

The approved supplier list is requested whichever ERP is live. An ERP holds vendors, but it does not record which of them are approved for what.

The routing export that an Infor M3 plant supplies goes, like any routing or cycle-time export, to Step 7, which mines setup hours and cycle times by work center as candidate machining data. Step 7 also receives the asset or equipment register, which feeds Step 3 as well and yields vocabulary and machine classes from its assets, work centers and cells. General tabular exports go to Step 3 for source identity, cadence, timezone hints and shift times. A shift calendar or HR document goes to Step 4 for the shift pattern, with only a hint about the day boundary.